**A stored version of `v1alpha1` on GKE 1.37.2-gke.1325000**

A `v1alpha1` entry among an Agent Sandbox resource type's stored versions blocks sandboxes once the GKE cluster has reached 1.37.2-gke.1325000 with the move to `v1beta1` unfinished. For as long as a type keeps that record, self-hosted Claude Managed Agents can't start a sandbox and can't resume one. The dispatcher, the component that polls the server for work and assigns each session a sandbox pod, reports the condition in its log as `failed to convert object version`.